**Q: How can one turn of my Python Claude chat wrapper get an extra request option, like effort, without me adding a new parameter to the method?**

Accept `**kwargs` and forward them, as `send` does in the `ConversationManager` multi-turn pattern for the Anthropic Python SDK:

```python
def send(self, user_message: str, **kwargs) -> str:
    self.messages.append({"role": "user", "content": user_message})
    response = self.client.messages.create(
        model=self.model,
        max_tokens=kwargs.get("max_tokens", 16000),
        system=self.system,
        messages=self.messages,
        **kwargs
    )
    ...
```

Extra keyword arguments go straight to `client.messages.create`, for example `conversation.send("Explain this proof.", output_config={"effort": "high"})` with `claude-opus-5-6`. When no `max_tokens` is given, 16000 is used. One Python detail: if callers will pass `max_tokens` themselves, change `kwargs.get` to `kwargs.pop`, or the keyword reaches `create` twice and Python raises a `TypeError`.